The head of an early-stage research group has four jobs to hand out this quarter: survey the published papers on a disease, shortlist proteins worth aiming a drug at, map who is already running studies in patients, and look into candidate genes and measurable markers. He wonders whether one tool for Claude suits all four. The Claude marketplace listing for the Amass Connector, a life sciences connector that cross-links publications, trials, drugs, genes, approvals and patents, names each of them among the workflows it can power. They appear as scientific literature reviews, drug and target discovery, clinical trial landscape analysis, and gene, target and biomarker exploration. Amass offers these as examples, so the list is not closed.